# Decision guide: four responses to a memory store nearing 10,000 memories

Ten thousand memories is the cap for each memory store in Claude Managed Agents, where memory stores (beta) hold what an agent keeps between sessions. At the cap, anything that would add a memory fails. That covers direct `POST /v1/memory_stores/{memory_store_id}/memories` calls and the agent's own file writes to unmapped paths. Memories already in the store stay readable and editable. The best remedy depends on why the store is growing, and pruning or condensing should happen before the store is full.

| What the store looks like | Response |
| --- | --- |
| Many memories are stale or redundant | Prune them one by one |
| The content is useful but fragmented | Run a dreaming session |
| The store has outgrown its useful scope | Add a fresh store beside it |
| One store serves every purpose | Split it into focused stores |

**Prune.** Remove a memory with `DELETE /v1/memory_stores/{memory_store_id}/memories/{memory_id}`, or `ant beta:memory-stores:memories delete` in the CLI. In the Python SDK, with `mem` as the memory and `store` as its store:

```python
client.beta.memory_stores.memories.delete(
    mem.id,
    memory_store_id=store.id,
)
```

**Dream.** A dreaming session consolidates fragmented content into a separate, new output store and does not modify the original. Point your sessions at the output store, then archive or delete the original.

**Add a fresh store.** Attach a new store for new content, and attach the old one with `read_only` access. The agent reads both and writes only to the new one.

**Split.** Every store counts toward its own 10,000 limit, so several small stores are less likely to fill than one general-purpose store. The recommended pattern is one store per user, one for shared domain knowledge and one for project-specific context.